A recruiting firm schedules Zoom interviews back to back, and the developer of its transcription bot notices that the bot sometimes fails to enter the next call right after leaving the last one. The error thrown by `client.join(payload)` reads "Invalid status".

In the Zoom RTMS SDK, that message means the SDK is still cleaning up from a previous session. The troubleshooting guide in the partner-built Zoom plugin of Anthropic's knowledge-work-plugins repository suggests catching the error and retrying the join after a delay. Its example waits 2 seconds:

```javascript
try {
  client.join(payload);
} catch (error) {
  if (error.message?.includes('Invalid status')) {
    console.warn('SDK cleaning up, retrying in 2s');
    
    setTimeout(() => {
      client.join(payload);
    }, 2000);
  }
}
```

The retry runs only when the error message contains "Invalid status", and the pause gives the SDK time to finish its cleanup.